Before blocking user-installed code in Claude Code, a team lead at a robotics startup hears objections. One engineer has a formatter wired into her settings file, another loves his custom status line, and several rely on `AGENTS.md`.

The lead can reassure them. The `allowManagedModsOnly` option, set in Claude Code managed settings, refuses users' mods, which are plugins that run code inside Claude Code. It leaves other customizations alone: hooks in settings files, hooks in a plugin's `hooks/hooks.json`, status lines, and `/goal` all work as before. Mods that ship as part of Claude Code aren't stopped either. `AGENTS.md` support is one of these built-in mods, and it keeps running. Each built-in mod has its own switch, so turning one off is a separate step from setting `allowManagedModsOnly`.